Shell commands in a Cowork session of the Claude Desktop app don't pass through the built-in `Bash` tool that Claude Code offers. Cowork brings its own tools for this work, one for running commands and another for fetching web content. Web fetches are handled by `mcp__workspace__web_fetch`, and the tool Claude calls for shell commands is named `mcp__workspace__bash`.